A climate-data nonprofit has analysis sessions on self-hosted Claude Managed Agents, running on Docker Compose. Since a rollback to 0.16.x, the sessions can't see their earlier datasets. A developer is drafting a script to put each dataset back by hand after the next upgrade.

For sessions that weren't archived, deleted, or lost in a database restore, the script isn't needed. Releases 0.16.x and earlier don't mount session volumes, the on-disk storage for session files, but those volumes remain. Upgrading again returns the files to `/workspace` as they were before the rollback.

The returned state is the pre-rollback one. Files created on the old release last only until the sandbox stops. Archived, deleted and restore-lost sessions need different handling: the upgrade deletes their volumes even with idle cleanup (timed deletion of idle sessions' files) off, so the developer copies those first.